`RawMessageStartEvent` and `RawContentBlockStartEvent` are raw event objects from the Claude Python SDK. They are the first two items produced when code loops over the result of `client.messages.create` called with `stream=True`: `RawMessageStartEvent` appears first and `RawContentBlockStartEvent` comes after it. Here `client` is the SDK client, `model` the model name and `messages` the conversation.

```python
stream = client.messages.create(
    model=model,
    max_tokens=1000,
    messages=messages,
    stream=True
)

for event in stream:
    print(event)
```